A traveler may already have an itinerary that Claude wrote, or may have no plan yet. Both cases are covered by one travel plugin in the Claude marketplace: it can build a new trip plan from scratch, and it can convert any Claude-generated itinerary into its own experience. According to the plugin's listing, a single click then lets the traveler keep refining the journey on the service itself. That plugin and the service share the name TravExp.